# How the interviews for "How people check Claude's work" were gathered

The Anthropic Education Report "How people check Claude's work", dated 2026-09-10, studies discernment, a part of AI fluency concerned with the accuracy and relevance of AI outputs. Its evidence is a set of interviews with Claude Academy participants about recent work they had done with Claude and how they vetted it.

Recruitment ran through an existing email. Everyone who registered for an AI Fluency course in Claude Academy during the fielding window found a note in the registration message offering an optional research conversation. Nobody was paid to take part, and the interview was separate from course enrollment. The sample is therefore self-selected: it consists of motivated learners who chose to get better at working with AI, and the report makes no prevalence claims beyond them.

The conversations were conducted by Anthropic Interviewer, a qualitative interviewer powered by Claude, which ran them under its standard consent flow. An interview combined open-ended accounts of real work with a structured survey module. In total, 129 people began an interview, and 94 of them finished all of it, survey module included.

Participant privacy shaped how the responses were handled. What a person said was not linked to that person's Claude Academy account, course progress or Claude.ai conversation data. The analysis contains no personally identifiable information. All of the data is self-report: it records what participants said about how they check Claude's work, and dramatic failures are likely over-represented compared with more forgettable ones.